**A quick test for what goes into Claude**

*I'm new at this nonprofit and no lawyer. When I'm halfway through a task and unsure whether something belongs in our organization's Claude account, is there a rule of thumb?*

Ask yourself one question: "would I be comfortable if a colleague saw this in a shared project?" If the answer is no, either leave the information out or strip the identifying details first. The test takes no legal training, so any staff member on a Claude Team or Enterprise plan can apply it. It's meant for doubtful cases and sits alongside your organization's AI use policy. Firmer rules still hold, such as keeping health and disability details out unless your organization has the HIPAA-ready version of Claude (Enterprise only).